A vendor's integration lead has moved his MCP client to the newest protocol, yet several customers still run servers on `2025-11-25`. He added a fallback to the old handshake and assumed the work was done.

The fallback is only part of it. In the Model Context Protocol (MCP) Streamable HTTP transport, revision 2026-07-28, servers and clients that need to interoperate with counterparts on versions `2025-03-26` through `2025-11-25` implement the behavior described in the corresponding older revision. They do so in addition to the version-negotiation fallback to `initialize`. Those revisions shaped the transport differently, with `Mcp-Session-Id` sessions, a standalone SSE stream opened by GET, server-sent JSON-RPC requests on streams, and `Last-Event-ID` resumption. For these customers, he follows the Streamable HTTP rules of `2025-11-25` once the client has fallen back.